When an agent runs for many turns and nothing states which reads come next, the model may group its tool calls into a single response less often than earlier models did. This can happen with Claude Fable 5.1, most noticeably in computer use, in harnesses built on bash and a text editor, and in custom coding agents. Applications doing standard function calling see no such change. For long agent loops on Claude Fable 5.1, add an instruction telling the model to batch independent tool calls.